**Q: Once someone adds my plugin on claude.ai or in Cowork, how do they get connected to my MCP server? Some of our customers are on Team plans, if that changes things.**

On claude.ai and in Cowork, the server entry from your plugin's `.mcp.json`, the file that references your remote MCP server by URL, is listed on the plugin's **Connectors** tab. The user adds or connects it there and signs in through your server's OAuth flow.

The plan does change things. On Team and Enterprise plans, an Owner adds the connector for the organization. After that, members connect with their own account. For your Team customers, that means an Owner acts first, and each member still signs in individually.